A help desk technician has just pushed a policy file to a test laptop and has no idea whether Claude Code picked it up. His first thought is to try forbidden commands one by one and see what happens.

Claude Code offers a direct check. Managed settings are the policy an organization deploys to its computers, for example to require Bash sandboxing, which limits where Claude's shell commands can write and which hosts they can reach. To confirm that the policy loaded, he types this at the Claude Code prompt:

```text
/status
```

In the output he finds the `Setting sources` line. When the managed policy has loaded, that line lists `Enterprise managed settings`. This is the first step in testing a sandboxing policy on one computer per platform, followed by confirming that a write outside the project fails.